A row whose status is "completed" but whose completed_at is null contradicts itself across columns. Other conflicts show up as a foreign key with no parent record, a negative quantity, an end date earlier than its start date, a percentage > 100, numbers kept as strings, dates in mixed formats, or one country appearing as "USA", "US", "United States" and "us". Grouped as cross-column consistency, referential integrity, business rule violations, type inconsistency and value format inconsistency, these are the five consistency checks in `/explore-data`, a skill of the data analyst plugin in Anthropic's knowledge-work-plugins repository.